**Show me the `tools` array for an async setup**

*Just the array, please. One slow custom tool, Claude Messages API.*

```json
[
  {
    "name": "run_tests",
    "description": "Run the test suite of one package. A run takes minutes.",
    "input_schema": { "type": "object", "properties": { "package": { "type": "string" } }, "required": ["package"] }
  },
  { "type": "wait_20261101", "name": "wait" }
]
```

The first entry is an ordinary custom tool definition with nothing async in it. The second is the wait tool, which Claude calls when it has nothing left to do or say until a result arrives. A call to `run_tests` turns async through your reply: answer it with a `tool_result` whose `status` is `"running"`, then send the outcome later. Use Claude Opus 4.8 or a newer model. No beta header is needed, and server tools and MCP connector tools can't be async.